**Why one cost code can show $200 or $250**

Two Usage and Cost Analytics API reports can give different totals for `CC-4410`. Take a $200 USD claude.ai project and a separate $50 USD chat outside it, both tagged `cost_code` = `CC-4410`. The $200 USD figure, with the remainder listed under no value, comes from a report by project tag. The $250 USD figure counts the outside chat's tag as well, and it comes from a report with chat and session tags, which eligible Claude Enterprise organizations can run in beta.